Priya runs a cell biology lab and has watched her students paste questions into Claude at random, with uneven results. She wants something organized that she can finish over a few afternoons and then recommend to the group. Claude Academy has a course for this: AI Fluency for Scientists, currently in beta. It is a structured program that teaches scientists how to approach their work in an AI-fluent way. The course has 40 lessons and takes about 3 hours in total, so Priya can block out an afternoon or split it across several sittings. One thing to tell her students before they begin: the course does not award a completion badge, so anyone hoping to collect one will not get it here.